Yusuf works in his company's busiest repository, and on the 24th of the month Claude answers his pull request with a comment containing "monthly spend limit for this repository is used up". He would like a review before shipping a search feature.

The message is one of the "⚠️ Code review skipped" comments that Code Review in Claude Code posts when the budget can't cover a review. This wording points to the repository's monthly spend limit, which has too little left for another review. Yusuf has two options. He can ask an Owner to raise that limit, or he can wait for spend to reset on the first of the month, counted in UTC. After either, commenting `@claude review` with write access gets the review that was skipped.